Every night, Hassan's sync job downloads an entire long-running Claude conversation and throws away everything it already stored. He wants only the messages from a chosen window of time.

Get chat messages in the Claude Compliance API, `GET /v1/compliance/apps/chats/{claude_chat_id}/messages`, filters by time through two optional query objects. `created_at` filters on when a message was created, and `updated_at` filters on when it was updated. Each object accepts the same four fields:

- `gt`: after the given time
- `gte`: at or after it
- `lt`: before it
- `lte`: at or before it

All values are RFC 3339 date-times, such as `2026-11-02T00:00:00Z`. For one day of new messages, Hassan sets `gte` on `created_at` to the start of that day and `lt` to the start of the next. For messages updated since his last run, he sets `gt` on `updated_at`.